A game-master bot changes its instructions partway through a session and raises reasoning effort on selected turns. Its developer plans to name Claude Sonnet 5 as the backup for declined requests.

That plan breaks a rule of server-side fallback, the Claude API beta (header `server-side-fallback-2026-07-01`) that retries refusals on models in the `fallbacks` list. Mid-conversation changes need every listed model to support `system` messages, and Claude Sonnet 5 lacks that support. Dropping only the instruction changes wouldn't help, because per-message effort is itself a `system` message and falls under the same requirement.

The bot should list only models that support `system` messages. Claude Opus 4.8 has its own catch: it ignores per-message effort and reports no error, so the raised effort has no effect on turns it answers.